Querying by sprint, by assignee, or by project plus status each has its own DynamoDB global secondary index (GSI) in the sample app specified for Anthropic's archived AWS re:Invent 2025 coding agent demo. Sprint queries use partition key `sprintId` and sort key `sortOrder`, which is GSI3. Assignee queries use `assigneeId` and `updatedAt`, which is GSI2. Project-and-status queries use `projectId` and `status#sortOrder`, which is GSI1. All three are defined in `prompts/canopy/BUILD_PLAN.md`, the build plan for Canopy.